Triple Whale's agents, powered by Claude, deliver insights in three formats at the same time: text analysis, data visualization, and interactive data presentations built with React components. Anthropic's case study of the ecommerce company says this multi-format approach helps users understand complex data and act on insights that would otherwise require specialized analysts.